# Tool Specifications and JSON Schema in the Claude API

A tool for the Claude API begins as a function in your own code. Once that function is written, the next step is a JSON schema that tells Claude which arguments the function expects and how to use it. The schema serves as documentation whose reader is Claude: from it, Claude learns when a tool should be called and how.

## Where the format comes from

JSON Schema was not created for language models or for tool calling. It is a data validation specification that has been in wide use for years. The AI community took it up because it offers a convenient way to describe a function's parameters and to validate data.

## The three parts

A complete tool specification has three main parts.

| Part | Contents |
|---|---|
| `name` | A clear, descriptive name, such as `get_weather` |
| `description` | What the tool does, when to use it, and what it returns |
| `input_schema` | The JSON schema for the function's arguments |

The third part is where JSON Schema itself appears. It is an object schema: `"type": "object"`, a `properties` map with one entry per argument, and a `required` list of argument names. A `get_weather` tool that needs a location has this `input_schema`:

```json
{
  "type": "object",
  "properties": {
    "location": {
      "type": "string",
      "description": "The place to get the weather for."
    }
  },
  "required": ["location"]
}
```

Here `location` is declared as a string under `properties`, and its name is repeated under `required` because the tool needs it.